**Q: I'm new to the Zoom Meeting SDK. What are the steps to get a meeting showing inside an element on my web page?**

You want Component View, the web mode that embeds a meeting in a specific DOM element. The Embed Meetings guide in the Zoom plugin (in Anthropic's knowledge-work-plugins repository) sets it up in four steps. Import `ZoomMtgEmbedded` from `@zoom/meetingsdk/embedded`, create a client with `ZoomMtgEmbedded.createClient()`, call `client.init()`, and then call `client.join()`. In `init()`, `zoomAppRoot` is the element that holds the meeting, and the guide sets `language` to `'en-US'`.

```javascript
import ZoomMtgEmbedded from '@zoom/meetingsdk/embedded';

const client = ZoomMtgEmbedded.createClient();

client.init({
  zoomAppRoot: document.getElementById('meetingSDKElement'),
  language: 'en-US',
});

client.join({
  sdkKey: 'YOUR_SDK_KEY',
  signature: 'YOUR_SIGNATURE',
  meetingNumber: 'MEETING_NUMBER',
  userName: 'User Name',
});
```